Five onboarding mistakes are flagged for Claude when it sets up a small business owner. Claude might skip the demo that proves a connection's value, or present every interview question together. It might write the business profile with no preview, describe a platform the way a product page would, or favor a vendor simply because the plugin has a connector for it. The list appears in gotchas.md, a reference file of the smb-onboard skill in Anthropic's Small Business plugin, found in the anthropics/knowledge-work-plugins repository on GitHub.